**Q: I'm new to these add-ins. What would shared context between Claude for Excel and Claude for PowerPoint look like for someone in finance?**

Anthropic illustrates it with a financial analyst. The analyst pulls comparable company financials from an open workbook and other data sources, then builds a trading comps table (a comparison of those companies) in Excel. Next, they drop the valuation summary into the pitch deck and draft the email to the MD, or managing director. In the example, all of this happens without switching tabs or re-explaining the dataset at each step. The scenario is an illustration rather than a customer case. Anthropic's reasoning behind it is that reducing the back-and-forth across tools is "the crux of getting to a finished deliverable faster."